An escape-room business builds its agent prompt from a template that reuses one variable twice: once when attaching the bookings file and once in the instruction to analyse it. The session is created without error, but the path in the instruction leads to nothing.

This is a known trap with file resources in Claude Managed Agents (beta). The `mount_path` given to an attached upload is rooted under `/mnt/session/uploads/`, so `mount_path: "/data.csv"` puts the file at `/mnt/session/uploads/data.csv`, and nothing exists at `/data.csv`. A prompt that points at the file should spell out the full path. A TypeScript template can derive it:

```ts
const mountPath = "/bookings.csv";
const resource = { type: "file", file_id: file.id, mount_path: mountPath };
const prompt = `Find the quietest time slots in /mnt/session/uploads${mountPath}`;
```

When `mount_path` is omitted, the full path to quote is `/mnt/session/uploads/<file_id>`.